For working with iManage documents from Claude, five tools carry the word "document" in their names. One is `download_document`, and the other four start with `get_`: `get_recent_documents`, `get_document_versions`, `get_document_profile` and `get_rows_from_csv_document`. They are part of the 14-tool set supplied by the iManage Work Connector for MCP, which the Claude marketplace lists as iManage Work.